**Q: When Bash runs inside Claude Code's sandbox, could the command tamper with the file that captures its own output?**

Claude Code 2.1.251 addressed this. The release changed how Bash command output files are created and how they are read back when commands run in the sandbox. The purpose of the change is that a sandboxed command cannot redirect those output files or replace them.

Both steps were changed, the creation of the file and the reading of it afterward. The change is scoped to commands running in the sandbox, and the files it protects are the ones that hold Bash command output.